Before each upgrade of self-hosted Claude Managed Agents, an operator can run through five questions to find recurring extra work. Do migrations run under their own database role? On Kubernetes, is the egress gateway in use, do sandboxes run an image you built yourself, or are files copied in and out of sandboxes with the Files API? On Docker Compose, is agent identity set up? Every yes identifies a customization that adds a step to this upgrade and to each later one.